Ravi inherited a data pipeline project along with a coding assistant setup that feels slightly broken and an instruction file that has grown to many screens, much of it repeating what the code already shows. He has been poking at both by hand.

Claude Code's `/doctor` command covers both jobs. Version 2.1.205 (July 8, 2026) turned `/doctor` into a full setup checkup that can diagnose issues and also fix them, and it gave the command the alias `/checkup`. Version 2.1.206 (July 9, 2026) added a check that proposes trimming checked-in `CLAUDE.md` files by cutting content Claude could derive from the codebase.

Inside a Claude Code session, Ravi types either name:

```
/doctor
/checkup
```

The `CLAUDE.md` trimming comes as a proposal, and he needs 2.1.206 or later to see it.